**`model_overloaded_error` isn't always the end of a thread**

`model_overloaded_error`, like `model_rate_limited_error`, is a type of `session.error` that can appear on the own stream of a thread in a Claude Managed Agents workflow run (beta), the execution of an agent-written program. The first indicates an overloaded model and the second a rate-limited model request. The error's `retry_status.type` says how serious it is. With `retrying`, the server is retrying the request and the thread keeps working. With `exhausted`, the thread has failed.